**Setting `organization_id` for Claude Tag**

`organization_id` goes in the provider block of Anthropic's Terraform provider and holds the ID of your Claude Enterprise organization. It is part of the setup for the `anthropic_beta_claude_tag_*` resources, which manage Claude's settings in Slack channels and workspaces. Install the provider first, then set this value. The resources work through the Claude Tag API, which is in beta and not available to organizations outside Claude Enterprise.